When a C# tool fails and you want to choose the wording that reaches Claude, do the work inside the tool body. Anthropic's C# SDK tool runner, a beta helper that runs the tool-calling loop, has no hook for examining a result before it is sent. Wrap the risky call in the `Run` delegate of the `BetaRunnableTool` with try/catch, record the failure in the catch block if needed, and then throw `BetaToolError`. Here `CallExternalWeatherService` is the application's own method.

```csharp
Run = async (toolUse, cancellationToken) =>
{
    try
    {
        return await CallExternalWeatherService(
            toolUse.Input["location"].GetString()!,
            cancellationToken
        );
    }
    catch (HttpRequestException ex)
    {
        throw new BetaToolError($"Weather service unavailable: {ex.Message}");
    }
},
```